The sign of a Claude Code native install on macOS or Linux is a symlink that points into `~/.local/share/claude/versions/`. You can see it by running `ls -la ~/.local/bin/claude`, which reports `No such file or directory` when no native install exists. Presence on disk is not the same as being reachable by the shell. Compare with `which -a claude`: when its output includes neither `~/.local/bin/claude` nor `~/.local/share/claude/bin/claude` although the first file exists, PATH is the thing to check.